`ExtraHeaders`, the Claude C# SDK setting for additional HTTP request headers, can't be assigned in an object initializer on the client: `new AnthropicClient { ExtraHeaders = ... }` doesn't compile. The setting has two working locations. One is a `ClientOptions` object handed to the `AnthropicClient` constructor, and the other is the options inside `WithOptions`, which produces a copy of a client.

```csharp
AnthropicClient client = new(new ClientOptions
{
    ExtraHeaders = new Dictionary<string, string> { ["anthropic-workspace-id"] = "wrkspc_..." },
});
```